# Role-based access in the Claude Console

The Claude Console controls what each member of an organization can do through roles. A role is a named set of permissions and capabilities, and the system is designed to help teams manage their API access securely. There are six distinct roles: User, Claude Code User, Limited Developer, Developer, Billing, and Admin.

The narrowest of the six is User. A person in this role works only in the playground and can also view MCP (Model Context Protocol) tunnels. API keys, usage logs, and billing details are all hidden from a User.

Claude Code User adds coding access. Its holders can use both the playground and Claude Code, can access the organization's Claude Code workspace, and can view MCP tunnels as a User can.

At the broad end is Admin, which combines the abilities of three other roles. Any action that a User, a Developer, or a Billing role holder can take is also available to an Admin. Admins additionally manage the organization's users and decide which role each one holds.

A role assigned at the organization level is a baseline, and it does not have to be the last word on a person's access. The Console also has Workspace roles, which can grant additional permissions on top of the organization role. For example, someone who is a User for the organization as a whole can be given Admin permissions within specific Workspaces. To understand what a person can do in a given Workspace, consider both layers: the organization role that sets the starting point and any Workspace role that adds to it.